**Which signal should wake the handler?**

A developer at a pet-boarding marketplace has a TypeScript web service with a public URL. She wants the code that runs her booking-cleanup agent's jobs to start only when a job begins, and she needs to know which notification to listen for.

In Claude Managed Agents (beta), this is a webhook-triggered self-hosted worker, and the event is `session.status_run_started`. When it fires, the handler wakes and starts polling the work queue, so no poller sits idle between runs. The webhook endpoint has to be reachable by Anthropic.

Her choice of tooling matters. The SDK workers in Python, TypeScript and Go all support webhook triggering, so her TypeScript service qualifies. The `ant` CLI worker does not; the only way it claims work is always-on polling. Had she prototyped with the CLI, this step would mean moving to an SDK worker.